"Add from Google Drive" is a feature in Claude's interface that illustrates how MCP (Model Context Protocol) resources work. The application code determines which documents are shown, and it also handles injecting their content into the chat context. Because the app performs both steps, the feature is a good picture of a resource, the app-controlled primitive of an MCP server.